**Q: I'm getting ready to file taxes and need capital gains out of TRES Finance. I believe Realized Gains & Losses has yearly totals already, so I wouldn't need to add them up myself. Am I right?**

Yes. For tax filing or capital gains, the `tres-report-advisor` skill in the TRES Finance plugin for Claude Code recommends Realized Gains & Losses, whose API type for programmatic generation is `EXTENDED_RAW_TRANSACTIONS`. The report has realized gains per transaction, and its Summary Per Year tab gives the annual totals. If the auditor needs lot-level detail, the skill says to add Cost Breakdown (`COST_BREAKDOWN_RAW_TRANSACTIONS`), which pairs transactions with a per-lot breakdown of COGS (cost of goods sold).